**Q: Tagged @Claude in a Slack group DM. Total silence, not even an error. What gives?**

No reply and no notice after a top-level `@Claude` mention in a group DM (a Slack direct message among several people) usually has one of two causes.

1. **Claude isn't in the group DM.** Claude Tag works only in a group DM that Claude has been added to. Start a new group DM that includes Claude as one of the people, then mention `@Claude` with your request.
2. **Your workspace uses the earlier Claude in Slack.** Ask your admin to move the workspace to Claude Tag.

Both causes look the same from your side. Check the participants first, and go to your admin if Claude is already among them.